Before any searching starts, a statement submitted to the claude-agent-sdk-demos research agent for fact-checking is to be taken apart. Claude is told to divide it into components that can be verified, to pick out the key facts requiring a check, and to note wherever the claim is ambiguous. The `/fact-check` command calls this opening step "Claim Decomposition".